A product manager at a team building on Hyperliquid wanted to see which plugin tools in Claude dealt with builders, as opposed to individual traders, and how to find out which assets were available.

Coinversa Pulse, a plugin in the Claude marketplace, names its tools in its listing. Ten begin with the builder prefix: `builder_cohorts`, `builder_fills`, `builder_journey`, `builder_leaderboard`, `builder_lifecycle`, `builder_orders`, `builder_overlap`, `builder_profile`, `builder_retention` and `builder_traders`. Two concern assets: `list_asset` and `list_assets`. The listing also mentions builder-DEX revenue and user analytics as something it offers to builders. These twelve are part of a set of over 100 tools, and Coinversa states that every one is read-only, so none of them places trades or touches funds.